If a lead and a helper look at the time at the same moment, they see the same number of seconds, because the team shares one clock. Each helper's brief also ends with the instruction the lead received, "Time matters here: do not spend time that can be avoided, and the earlier a correct result is obtained, the better." That is how the elapsed-time technique (the sentence plus an `[elapsed 252s]`-style marker) extends to Claude API agent teams. When Anthropic measured it with Claude Opus 5.5, helpers' reports were delivered after the clock as their own message instead of inside the final tool result.